**A score that nobody in the meeting can use**

Elena, a rep selling catering contracts, asked Claude Cowork only to "rate my deals." She brought the numbers to her manager, who asked what they measured. Elena had no answer.

The fix is in the prompt: a pipeline review request in Claude Cowork should spell out the scoring criteria. Naming them gives Cowork the rubric that the manager uses, so the score means something in the meeting instead of being a generic health number.

Elena's manager judges deals on hygiene, a real next step and age in stage, so she rewrites the request:

```
Score each open opp in this week's pipeline on stage hygiene, whether there's a real next step, and how long it's sat in stage.
```

Each opportunity ("opp") is now scored on the three things her manager asks about.